**Q: Every quarter I pull a board packet together from documents on my laptop, plus stuff scattered across Drive and email. Does Anthropic have anything that can work across all of that?**

A: Claude Cowork is built for that kind of job. It is a desktop application in which Claude completes multi-step projects across local files and connected apps. Cowork reads and writes local documents, and it calls connected services such as Google Drive, Gmail, Box and Asana. Preparing a board packet is one of the projects that Anthropic's guide "Claude for the financial industry" names as suited to Cowork, along with building a pitch book and reconciling a month-end close.